**Code Review questions from pull request authors**

*What is posting these comments on my pull request?*
Your Claude organization has enabled Code Review, a managed service, for a set of GitHub repositories that includes yours. Claude reviews pull requests there. Its findings arrive as inline comments, as a summary in the review body, and in a check run called **Claude Code Review**.

*How do I ask for another review?*
Comment `@claude review` on the pull request. Post it as a top-level pull request comment.

*Must I clear every finding before merging?*
Only if your repository's rules demand it. Open findings don't prevent a merge unless those rules block it. One rule to look for is branch protection that requires conversation resolution: under it, you resolve the thread of each finding before you merge.

*Claude flags the same sort of thing on pull request after pull request. How do I stop that?*
Go to a maintainer and ask for a rule in the repository's `REVIEW.md` file. That is the remedy when the same kind of finding keeps coming back.

*Our plan doesn't include Code Review. Can Claude still check my branch?*
Yes. Open a Claude Code session and review the branch locally with this command:

```text
/code-review
```

`/code-review` is a command for a Claude Code session, while `@claude review` is a GitHub comment that requests a review from the managed service.